Daniel's dashboard labels each failed agent session by its error type. The labels come from a lookup table that he wrote in October 2026, and any type missing from it appears as "unknown failure", which tells the on-call engineer nothing.

Two entries belong in that table. Version 2.4.0 of the Anthropic Python SDK, released on 2026-11-02, added the session error types `tool_use_limit_reached_error` and `compaction_limit_reached_error`. The first names a tool use limit and the second names a compaction limit. Daniel should upgrade to 2.4.0 or later and add both strings exactly:

```python
LABELS = {
    "tool_use_limit_reached_error": "Tool use limit reached",
    "compaction_limit_reached_error": "Compaction limit reached",
}
```